# Annotated terminal session: quiescing a Docker Compose stack before the upgrade backup

This walkthrough stops work on self-hosted Claude Managed Agents running on Docker Compose with the egress gateway, ahead of an upgrade to 0.20.0. The maintenance window opens here. It uses two terminals: one for Compose commands, and one that points to the self-hosted server.

**Terminal 1, preparation**

```bash
unset ANTHROPIC_BASE_URL ANTHROPIC_API_KEY ANTHROPIC_AUTH_TOKEN
export COMPOSE_FILE=docker-compose.yml:docker-compose.egress.yml
```

Without the `unset`, Compose hands those three values to the server, which then uses them for model calls. The `COMPOSE_FILE` line is needed because this stack has an extra file. The list must be complete, with `docker-compose.yml` and any `docker-compose.override.yml` in it. A stack with a custom project name also exports it as `COMPOSE_PROJECT_NAME`.

**Terminal 2, draining**

After clients stop sending messages, repeat this until no session is running, and interrupt the agent of any session that won't finish:

```bash
ant beta:sessions list --status running
```

Workers that run outside the stack need each of their sessions stopped gracefully. Those requests go to the self-hosted server, not to `api.anthropic.com`. Continue when no work item is `stopping`.

**The pause**

Idle sandboxes need time to save their memory store files. Read `CMA_SANDBOX_MAX_IDLE` in the old `.env` and wait that long plus 1 minute. With defaults, the wait is 2 minutes.

**Terminal 1, in the old Compose directory**

```bash
docker compose stop sandbox cma-egress
```

Drop `cma-egress` if there's no egress gateway. The server is still up at this point, which matters: sandboxes stopped without it lose unsaved memory store files. The remaining services keep running, since the backup needs the stack's database.